A malware-analysis sandbox has a Python backend and a settings page where customers ask how to use their Anthropic program approval inside the product. Support staff currently reply with the portal's home address, which carries nothing about the customer's account on the sandbox.

The Claude API creates a link tied to a specific user profile, the record that identifies one end customer's traffic. Call `POST /v1/user_profiles/{id}/action_urls`, put the profile's ID in the path, and give `action.type` the value `enroll_end_user` in the body. With the Python SDK:

```python
client = anthropic.Anthropic()

action_url = client.user_profiles.action_urls.create(
    "uprof_011CZkZCu8hGbp5mYRQgUmz9",
    action={"type": "enroll_end_user"},
)

print(action_url.url)
```

The value in `action_url.url` is the enrollment link. It opens Anthropic's Verification Portal, where the customer links the profile to its own organization. On Claude Platform on AWS, the link comes from a different endpoint, `enrollment_url`.